**If the OAuth callback is an error there's no code to protect, so can my MCP client skip the issuer check and show the user the message?**

It can't. Under the Model Context Protocol authorization specification, version 2026-07-28, validation of the `iss` parameter applies to error responses just as it does to successful ones. Your client compares the `iss` in the response with the issuer it recorded from the authorization server's validated metadata before redirecting. When the two don't match, the client MUST NOT act on or display `error`, `error_description` or `error_uri`. The ban covers both your program logic and your user interface, so run the check before reading those fields into either.